**Q: Backdrop shader in my Claude Code mod won't run. Only the `Svg` shows, and reduced motion is off. How do I find a bad line?**

Use the validator in the Claude Code CLI. A shader file that breaks a rule is one reason a backdrop in the Desktop app's Code tab shows only its `Svg`. Run `claude plugin validate` on the mod's directory in your shell. For a mod named `glow`, from `~/.claude/skills/`:

```bash
claude plugin validate ./glow
```

Fix the line that the output names. Shader files are written in a subset of TypeScript without `while` loops, recursion, or imports from other files. The CLI has its own version number, and one older than v2.1.326 reports `"ui.pointer" is not an event` for a mod with that hook, so update it in that case.